**With client-side compaction gone from the tool runner, I figured a token threshold is the only control left. True?**

There are two controls. In the Claude TypeScript and Ruby SDKs for API version `2026-10-21`, the tool runner can compact (summarize) a conversation automatically or when you tell it to.

For automatic compaction, add a `compact_20260112` edit to `context_management` and pass the `compact-2026-01-12` beta. Its `input_tokens` trigger sets the threshold, which must be at least 50,000 tokens.

To decide the timing in your own code, call a method on the runner: `runner.compactBeforeNextTurn()` in TypeScript, or `compact_before_next_turn` in Ruby. Choose the edit when conversation size should decide, and the method call when your application logic should.